**Q: I've integrated plenty of services and I'm wary of loose interfaces. With tool use, does Claude just vaguely signal that it wants "more info"?**

No. Structured interaction is one of the core benefits of tool use, the pattern in which Claude asks your application for outside data. Claude knows exactly what information it needs and how to ask for it. Your application first supplies instructions on how external data can be obtained, and Claude responds with specific details about the data it wants. For a weather question, that means a request for weather data for the particular location, which your server can then fetch.